**I assumed the Anthropic Python SDK looks only at the HTTP status when it decides to retry a Claude API call. Is that right? And how long does it pause before trying again?**

The status code is not always the deciding factor. When a response carries an `x-should-retry` header, whose value is `true` or `false`, the Python SDK obeys that header and sets the status aside. A response marked `false` is therefore not retried even if its status, such as a 5xx, would normally qualify.

The pause between attempts can come from the response too. If there is a `retry-after` header, the SDK waits for the length of time it specifies. Otherwise the SDK uses a short exponential backoff.